**`transform_schema()` generates a model's schema once**

`transform_schema()`, part of structured outputs in the Anthropic Python SDK, began generating a model class's JSON schema only once in version 2.16.0 (2026-12-01). A model whose schema changes after it is first passed keeps its first schema, which was already the behavior with `parse()` and `stream()`. Passing the schema itself makes it regenerate on every call:

```python
transform_schema(Model)                      # keeps the first schema
transform_schema(Model.model_json_schema())  # generated on every call
```